**Foundation phase: metrics and change management**

The Foundation phase, the first of four in a Claude for nonprofits rollout, includes planning work alongside technical setup. Admins define success metrics, drawing on two inputs: the usage analytics dashboard and surveys. They also plan a change management strategy, meaning a plan for guiding staff through the adoption of Claude, and that strategy includes success criteria.